Claude's multilingual capabilities allow it to classify customer support tickets written in various languages. It does so without separate models for each language and without extensive translation processes. Traditional machine learning approaches typically require one or the other for every supported language. Using Claude for ticket routing therefore streamlines support for global customer bases.